**Briefing: What the Small Business Plugin Is and How It Limits Its Own Actions**

**Subject.** "Small Business — Your AI Business Assistant" is a plugin made by Anthropic and hosted on GitHub in anthropics/knowledge-work-plugins. It supplies Claude with 44 skills for helping run a small business, covering finance, sales, marketing, operations and hiring. A router that understands plain English comes with them.

**Version.** The plugin's README lists 1.35.4 as the current version, with the date 2026-12-16.

**Availability.** In Cowork, the plugin is installed from claude.com/plugins. In Claude Code, the marketplace is added first and the plugin is installed second:

```bash
claude plugin marketplace add anthropics/knowledge-work-plugins
claude plugin install small-business@knowledge-work-plugins
```

**Approval gates.** The README describes a pause before action in every skill. An explicit yes from the user is required before anything is sent, posted, paid or written to the user's systems. Two money tasks receive specific treatment. Bills pass through two separate approvals, one for coding them and one for paying them. Payroll is only staged, and the user is the one who presses the button.

**Handling of numbers.** Under the label "No invented numbers," the README states that a figure that can't be read is reported as unreadable and is never guessed.

**Handling of data.** Under the label "Your data stays yours," the README states that skills read what they need for the run and write only what the user approves.